claude.ai chats and Cowork tasks check a plugin file for secret keys before sending it, according to the changelog for Claude Code 2.1.323. When the file may hold a secret key, they ask the user first. The entry is listed among the changes in that release and applies to both surfaces.